**`compaction` returns a 400 error once async results exist**

In the Claude Messages API, `compaction` is the request parameter for compaction on demand, and that feature is not available with async tools. If `messages` holds a running result or a late result (the results that async calls produce while in progress or afterward), a request that sets `compaction` fails with a 400 error. Waiting for the calls to finish doesn't help, because the error persists after every call has ended. The `compact_20260112` edit is a separate mechanism, compaction at a token threshold, and async tools support it.